**Q: Could I drop a small README into the organization ID folder of our Claude storage bucket? It's only adding a file, nothing gets overwritten.**

Adding counts too, so leave the README out. In a Google Cloud bucket set up as customer-owned storage for Enterprise Frontier Safeguards (beta), the folder named after your Anthropic organization ID must be left as it is. Don't add, change, move or delete objects there.

Exactly one kind of file is exempt: your team's response files. Those go under `review-responses/` inside that folder. For an organization whose ID is `8a3f2c1e-5b7d-4e9a-a1c6-2f4e8d0b7c35`, the location within the bucket is:

```
8a3f2c1e-5b7d-4e9a-a1c6-2f4e8d0b7c35/review-responses/
```